An organization that wants to show the value of its Claude Enterprise deployment can ask its users directly. A user survey checks whether each person saves three or more hours a week. A quarterly survey checks whether satisfaction reaches at least 4.0 on a 5.0 scale. Users also self-report whether Claude augments five or more of their tasks weekly. These suggested targets make up the Impact metric category that Anthropic proposes for measuring a deployment's success.